**The readiness check on a self-hosted Claude Managed Agents server**

Self-hosted Claude Managed Agents, run on one machine with the development-only Docker Compose stack, has a readiness check with two unhealthy answers: `degraded` and `not_ready`. They call for different responses.

A `not_ready` answer lists individual checks, each with a state. The check marked `failed` locates the fault:

| Failed check | Meaning | Response |
|---|---|---|
| `upstream` | The Claude API refused your Claude API key. | Fix `ANTHROPIC_API_KEY` in `.env`, then run `docker compose up -d`. |
| `database` | The database refused the server's login (a wrong password, for instance), or an open connection broke. | Read `docker compose logs -f cma-server` to learn which. |

Each row has a qualification. For `upstream`, a value of `ANTHROPIC_API_KEY` in your shell wins over the one in `.env`, so run `unset ANTHROPIC_API_KEY` before `docker compose up -d` if the shell sets it. For `database`, the log might show neither a rejected login nor a broken connection. In that case, confirm that the server can reach the database.

A check that stays `degraded`, or a stack where every turn fails, has one known cause worth ruling out first. The `ant` CLI is pointed at the local server with `ANTHROPIC_BASE_URL=http://127.0.0.1:8400`. When `docker compose up` runs in a terminal with that value, Compose hands it to the server, which then sends its requests to itself and not to the Claude API. Running `docker compose up -d` from a terminal without the variable corrects this. If that wasn't the cause, the server log, `docker compose logs -f cma-server`, records what failed.